**Q: Versori Skills plugin: what is the generated code based on?**

Gathered API documentation, according to Versori. The Versori Skills plugin, which gives Claude skills for building data integrations with the Versori platform and the versori-run SDK, takes what its Claude marketplace listing calls "a research-first approach that grounds code generation in gathered API documentation." In plain terms, research comes first, and the API documentation that has been collected serves as the basis for the code that Claude writes. The code in question includes the type-safe TypeScript workflows that the plugin lets Claude generate. This account of the approach is Versori's own, as the maker of the plugin.